**Highlighting contract clauses: upload the PDF or page images to Claude?**

*I'm building a viewer that draws highlights where Claude finds each clause. PDF upload looks simplest, and I figured coordinates would come back in page units.*

Send page images instead. With Claude's PDF support, pages are rasterized (converted to images) on the server at dimensions you don't control, so the returned coordinates can't be reliably mapped back onto the page. For highlights, render each page to an image yourself, then pre-resize it to the size the model will process, taking into account both the edge limit and the visual token limit of its resolution tier. Ask for pixel coordinates. They then correspond one-to-one with the image you hold, and you know how that image relates to the page.